Building a themed crossword with Claude takes many rounds, and Claude reasons at length in each round about which words fit the grid. The developer of the puzzle tool has been stripping that accumulated reasoning from the conversation with custom code and would like to stop maintaining it.

The matching feature is thinking block clearing, a part of context editing, Claude Platform's set of strategies for managing conversation context automatically. Thinking block clearing was added on October 28, 2025, to manage thinking blocks automatically, and its identifier is:

```
clear_thinking_20251015
```

The digits in the identifier differ from the October 28 release date, so the string should be copied exactly. Context editing itself had launched in beta on September 29, 2025, when it supported clearing older tool results and tool calls near token limits.